`sparkSummary`, the Common Room Contact property that holds Spark's background and persona for a person, can be null. The Common Room plugin's contact-research skill tells Claude what to do then. If real activity exists, such as recent actions or website visits, Claude infers a persona from that activity and says it is inferred. With neither Spark nor activity, the persona is Unknown, and the skill warns never to guess one from title alone.